A developer is building a writing assistant for novelists that keeps character notes across sessions in an existing document store. That store produces its own status messages, and he worries that Claude will fail unless every reply matches a fixed sentence character for character.

With the memory tool on Claude Platform, coverage and wording are separate matters. His client-side handler must deal with every memory command, including `view`, `create`, `str_replace` and `insert`. The behaviors and return strings specified for these commands, however, are recommendations. Claude reads whatever text arrives in the `tool_result` block, so an application may return different strings when it needs to.

For example, the recommended success text for `create` is `"File created successfully at: {path}"`. He can return that, or a message of his own that suits the document store.